**Legend: cells, greyed scores and badges in a hillclimb report**

The hillclimb eval tooling in the Claude API skill renders `report.html` from a state in the hillclimb state schema (v2). A *variant* is one version under test, the *baseline* is the variant listed first, and a *rep* is one repeated run of a case.

| On screen | Meaning |
|---|---|
| `67% (2/3)` in a cell | A binary metric with `reps > 1`. The cell gives the rep-level pass rate: two of three reps passed. |
| `mean ± sd` in a cell | A float metric, shown as its mean and standard deviation. |
| Greyed score, "within noise" badge | The score's `significant` flag is `false`: it is not significant relative to the baseline. |
| WARNING badge on a variant | The variant has a `suspicious.note`. Hover over the badge to read it. |

The greyed state comes from the `SplitScore` type:

```ts
{
  score:  number,
  ci_lo?: number,
  ci_hi?: number,
  n?:     number,
  significant?: boolean,
}
```

Apart from `score`, every field carries a `?`: the confidence interval bounds `ci_lo` and `ci_hi`, the count `n` and the `significant` flag are all optional. This value would be greyed out and labelled "within noise":

```json
{ "score": 0.74, "ci_lo": 0.66, "ci_hi": 0.82, "n": 120, "significant": false }
```

The two badges answer different questions. "Within noise" concerns one score's comparison with the baseline. WARNING carries a written note about a whole variant, and it removes nothing: a flagged variant remains in every table and every chart.